**Odd question from a newcomer: if pruning old search results changes the prompt, shouldn't cached reads collapse? How bad did it get?**

They dropped but did not collapse. In Anthropic's long triage agent runs on Claude Sonnet 5 (August 19, 2026), 95% of prompt tokens were read from the prompt cache when no context lifecycle lever was added. With the prune, that share fell to 85% over the whole run, and context editing also landed at 85%. For the prune, the split was 89% on the first request after a task boundary and 81% on the other requests. An equal cache share did not mean equal spend: against the $1.09 USD baseline, the prune cost 39% less while context editing cost 4% more, which counted as no change.